**Which command starts a migration to Confidence**

Starting a feature flag migration to Spotify Confidence from Claude Code means choosing the slash command that matches the platform being left. Flags in PostHog call for `/confidence:migrate-posthog`, and flags in Statsig call for `/confidence:migrate-statsig`. Eppo users run `/confidence:migrate-eppo`, while Optimizely users run `/confidence:migrate-optimizely`. For example, a move from Eppo begins with:

```
/confidence:migrate-eppo
```

These commands belong to the Confidence plugin for Claude Code.